**My `create_order` tool has nested objects for address and line items. What does its definition need now that Claude Sonnet 5.6 has no forced tool use?**

Mark the tool `strict: true`, then set `additionalProperties: false` on every object in its schema. That covers the address object and the line item object as well as the top level. Strict tool use supports only a subset of JSON Schema, so review your schema keywords, and update your response handling, for example by running calls only at the `tool_use` stop reason.

Be selective with the flag: set `strict: true` only on tools that need it. If the same Claude Sonnet 5.6 request uses the MCP, computer use or browser use toolsets, leave it off those, because they don't accept it.